**How to connect ICD-10 Codes to Claude**

ICD-10 Codes is the connector that lets Claude work with ICD-10-CM diagnosis codes and ICD-10-PCS procedure codes, 2026 edition. It depends on Claude's ability to use remote connectors, and it supports searching, validating and exploring the code hierarchies needed for HIPAA-compliant billing and clinical documentation. The setup differs by role and by product.

**Organization Owners on Team and Enterprise plans**

1. Navigate to Organization settings > Connectors.
2. Use the Add button to browse all available connectors.
3. Find ICD-10 Codes and add it for your team.

**Individual Claude users**

1. Open ICD-10 Codes in the connectors directory.
2. Connect it to Claude.

**Claude Code users**

In Claude Code the integration is installed as a plugin. Add the marketplace first, then install the healthcare plugin from it:

```
/plugin marketplace add anthropics/healthcare
/plugin install healthcare@healthcare
```

Restart Claude Code after the install. Then run the following command and verify that the ICD10 Codes server is connected:

```
/mcp
```

**What the connection provides**

Six tools come with the connector: `search_codes`, `lookup_code`, `validate_code`, `get_hierarchy`, `get_by_category` and `get_by_body_system`. You write requests to Claude in ordinary language. A first prompt could be a diagnosis search such as "Search for diagnosis codes related to hypertension with chronic kidney disease", or a procedure check such as "Validate this procedure code 0DTJ4ZZ - is it valid for inpatient hospital billing?"